**Who holds which power in the openshell-policy quickstart**

The openshell-policy quickstart in anthropics/claude-quickstarts divides its work among several parties. Each kind of agent has a profile with a signed ceiling, the most network access that its sessions may ever hold. The trust root includes `signers.yaml`, where signing keys are entered.

The **policy owner** makes the signing key on their own machine, never on the sandbox host, with `agentpolicy ceiling keygen --key <file> --identity <you@corp>`. Its output is the entry for `policy/signers.yaml`. This person should own `policy/`, `agentpolicy.yaml` and the directories above them. The commands `check` and `ceiling`, and `promote` and `shrink` with `--apply`, are for a person who can write `policy/`.

The **service account** runs the services and can write only `state/`. With `protect_signers: true` set, the services refuse to run if that account could edit or replace `signers.yaml`.

The **operator** works on the sandbox host and maps each agent kind's self-hosted environment to a profile with `agentpolicy environment set <env_id> <name>`. No worker goes to an unmapped environment.

The **session creator** chooses the environment, and therefore the profile. This is why `profiles.<name>.agents` in `agentpolicy.yaml` should list the agents that a profile admits. Nothing in a session's or an agent's metadata is read.

The **sessions** themselves influence policy through `agentpolicy promote --profile <name>`, which prints the grants that they were given and then used as a diff of `policy.yaml`, proved inside the ceiling. The change affects what every later session of that kind starts with, and it rests on the word of the sessions that asked, so a person should read it. Because `--apply` recomputes the plan before writing, `git diff` needs reading before the commit.